**Q: If `left_click_drag` exists, why does the computer use toolset bother with separate mouse down and mouse up actions?**

They cover the cases the single call can't describe. In `computer_toolset_20260801`, `left_click_drag` is a complete gesture: your application presses at `start_coordinate`, drags to `coordinate` and releases. Modifier keys can ride along in the optional `text` field.

```json
{ "start_coordinate": [200, 300], "coordinate": [600, 300] }
```

That input names one start and one end. For a drag that `left_click_drag` can't express, Claude has `left_mouse_down` and `left_mouse_up`, which press and release the left button as separate calls. Both take `{}` and act at the current cursor position, so the cursor is placed with `mouse_move` first.